**What an absent `version` means, and why the answer depends on the reference**

The Anthropic Terraform provider versions both agents and skills in Claude Managed Agents, but a reference that omits `version` behaves differently for each.

*Skills float.* An `anthropic_skill` gains a version with every apply that alters one of its files, and `latest_version_id` reports the newest. An agent whose `skills` argument lists the skill without a `version` runs whichever version is latest. A version that someone publishes outside Terraform gets noticed: the next plan prints "Skill changed outside Terraform", can't display the file differences, and proposes to publish the declared files as another new version, which the next apply does.

*Agents hold still.* An `anthropic_beta_deployment` that names its agent without `version` keeps the version it has when the agent gets a newer one. An `id`-only entry in a `predefined_agents` list (the agents available as subagents or to workflows, set under `multiagent`) also keeps its version. Such an entry picks up the latest version at two moments only: when it is first applied, and when its position in the list shifts, for instance because an entry above it was added or removed.

*To make an agent reference follow changes, reference the attribute.*

```hcl
# In an anthropic_beta_deployment
agent = { agent = { id = anthropic_beta_agent.reporter.id, version = anthropic_beta_agent.reporter.version } }

# An entry in predefined_agents
{ agent = { id = anthropic_beta_agent.researcher.id, version = anthropic_beta_agent.researcher.version } }
```

With the first line, an apply that changes the reporter moves the deployment to the new version too. With the second, an apply that changes the researcher updates the list.